**When "running now, output later" is the wrong pattern for a call**

Answering a call as running and following up afterward suits most slow tools on the Claude Messages API, and both kinds of result accept the ordinary `tool_result` content. One type of output breaks the pattern. For it, your application waits until the tool is done and replies a single time, so the first result is the final one. The content in question is the `tool_reference` block, which async tools exclude from running results and late results alike.